**A listed tool vanishes with no error**

Grace, a QA engineer, names a built-in tool in her subagent's `tools` field alongside `Read` and `Bash`. The subagent starts cleanly in Claude Code, shows no error, and yet doesn't have that tool. She rechecks her spelling several times.

The spelling may be fine. Subagents run in the background by default, and a background subagent keeps every MCP tool plus a fixed list of built-in tools, such as `Read`, `Grep`, `Glob`, `Bash`, `Edit`, and `Write`. Claude Code removes most built-in tools outside that list, whether the subagent inherited them or the `tools` field names them.

The removal is silent. It reports an error only when it leaves the `tools` list resolving to nothing. Grace's subagent still had `Read` and `Bash`, so nothing was reported. She rewrites its system prompt to rely only on tools that background subagents keep.